`speeds[]` filters a usage report to one speed, and its valid values are `standard` and `fast`. It belongs to the `speed` dimension of `/v1/organizations/usage_report/messages`, which is useful for monitoring fast mode against standard usage; `group_by[]=speed` groups by the same dimension. This request keeps only fast mode usage:

```bash
curl "https://api.anthropic.com/v1/organizations/usage_report/messages?\
starting_at=2026-02-01T00:00:00Z&\
ending_at=2026-02-08T00:00:00Z&\
speeds[]=fast&\
group_by[]=model&\
bucket_width=1d" \
  -H "anthropic-version: 2026-10-21" \
  -H "x-api-key: $ANTHROPIC_ADMIN_KEY"
```

The endpoint is in Claude Platform's legacy Usage and Cost API for Claude Console organizations. New integrations should use the beta Usage and Cost Analytics API.